**Create a plugin** is one of two creation options in the plugins **Add** menu in claude.ai and the Claude desktop app. It opens a form where you enter the plugin's name and what it helps with. After the form, you write the plugin's skills, commands, and connectors in an editor. Pick it instead of **Create with Claude**, the option where Claude assembles the plugin from your description, when you already know what each piece should say.